**Must a fallback credit retry start from scratch if the model doesn't allow prefill?**

My understanding is that ending `messages` with an assistant turn is a 400 on models without prefill, so I assume I have to throw away the partial answer from a refusal. Beta Messages API.

**Answer:** Not necessarily. A `fallback_credit_token`, the code in a refusal's `stop_details` that refunds the cache-miss cost on the fallback model, has two retry forms. One resends the same body: `system`, `messages`, `tools`, and other render-shaping fields. The other sends that body plus one appended `assistant` message holding the refusal's partial text and paired server-tool blocks, with trailing whitespace stripped from the final text block. The token authorizes that appended turn as an assistant-prefill continuation, even on models that otherwise disallow prefill. Check `fallback_has_prefill_claim` to see whether the second form is available.